Viktor, a data engineer, has several MCP servers connected to Claude Code, each supplying many tools. When he runs the context command in his terminal, he notices that the table Claude reads doesn't list every tool and asks why.

Claude Code 2.1.319 improved `/context` at the terminal so that the table Claude reads stays short. It does this in two ways. Each list in the table keeps only its 10 largest rows. And MCP tools that load on demand share one row per server until they're called.

For Viktor, a server with dozens of on-demand tools takes up a single row while none of them has been called, and no list runs past its 10 largest entries. He produces the table with:

```
/context
```